Step 1 of compose-outreach, the outreach skill in the Common Room plugin, is named "Look Up the Target". It has Claude retrieve from Common Room the target's recent product activity and engagement, community activity, third-party intent signals (job postings, news, funding) and relationship history (prior contact, meetings, email opens). A named person is researched directly. When only a company is given, Claude picks the best contact by title, engagement and role. Contacts who have opted out are left out, so they can't be researched, drafted for or enrolled through this skill.